In CI (continuous integration), the recommended way to authenticate the Anthropic Terraform provider through workload identity federation is a federation profile, according to the provider's docs. The profile takes the place of the three variables that the provider otherwise accepts for federation. Those variables are named `ANTHROPIC_FEDERATION_RULE_ID`, `ANTHROPIC_ORGANIZATION_ID`, and `ANTHROPIC_IDENTITY_TOKEN_FILE`.